**Shutting off a key from the terminal during an on-call shift**

At two in the morning, Amara gets paged: a buggy test harness is stuck in a loop, sending request after request to the Claude API. She has a terminal open and wants one command that stops the harness's key.

The beta Disable API Key endpoint of the Claude API does this with an empty POST, which curl sends as follows:

```bash
curl https://api.anthropic.com/v1/organizations/api_keys/$API_KEY_ID/disable \
    -X POST \
    -H 'Content-Length: 0' \
    -H 'anthropic-version: 2026-10-21' \
    -H "Authorization: Bearer $ANTHROPIC_API_KEY"
```

The two variables play different roles. `$API_KEY_ID` is the ID of the key being turned off, and `$ANTHROPIC_API_KEY` is the bearer credential that authorizes Amara's call. The request carries no body, hence `Content-Length: 0`. Afterwards the harness key's `status` is `inactive`, and requests that use it are refused until it is enabled again.